**`ANTHROPIC_API_KEY` and other settings that override Bedrock in `ant`**

`ANTHROPIC_API_KEY` takes precedence over the Bedrock region setting (`ANTHROPIC_BEDROCK_REGION` or `--bedrock-region`) in the `ant` CLI, and it can send a request for Claude somewhere other than Amazon Bedrock. The same is true of `ANTHROPIC_AUTH_TOKEN`, an `ant` profile set with `--profile` or `ANTHROPIC_PROFILE`, Workload Identity Federation variables, and settings for other cloud platforms. Leave all of them unset when you want `ant` to reach Bedrock's `bedrock-runtime` endpoint.